**The `tool_choice` parameter in the Claude Messages API**

`tool_choice` controls whether Claude calls the tools in a request. The Java and PHP SDKs spell it `toolChoice`, and the C# and Go SDKs spell it `ToolChoice`. It has four options:

- `auto`: Claude determines whether to call a tool.
- `any`: Claude must call one of the tools and picks which.
- `tool`: Claude must call the tool that you name.
- `none`: Claude can't call tools.

The `any` and `tool` types return a 400 error on Claude Fable 5.2 and 5.1, Mythos 5.2 and 5.1, Opus 5.6 and 5.5, and Sonnet 5.6 and 5.5.